**Why files leave Claude Code's tasks, shell-snapshots and backups folders**

Someone who finds older content gone from `~/.claude/backups/`, `~/.claude/tasks/` or `~/.claude/shell-snapshots/` may be seeing Claude Code's retention sweep at work. Those three folders were brought into the sweep on April 22, 2026, in version 2.1.117, which widened its reach beyond the earlier coverage. The setting that this sweep belongs to is named `cleanupPeriodDays`.